**Why do `usage` and `stats` report different `active_seconds` for the same Managed Agents session? Which one drives cost?**

They handle concurrent threads differently. In Claude Managed Agents (beta), `usage.active_seconds` is the cumulative time when at least one thread was running, so overlapping work counts once. The `active_seconds` in `stats` adds up each thread's own active time, so overlap counts for every thread involved.

Suppose two threads run side by side for the same 60 seconds. That stretch adds 60 to the `usage` figure and 120 to the `stats` figure. The session's runtime cost is priced on the `usage` value.